The misconception watch in the math teacher plan of the `k12-lesson-differentiation` skill, published in anthropics/k12-teacher-skills, pairs an error pattern with a teacher prompt. It runs to at most 2 sentences for each tier that needs one. Claude places it in one `callout` block in note style, directly after the Tier Design table, and the skill's math reference says never to bury these notes in the table or in a paragraph.